Inference credential, in self-hosted Claude Managed Agents, means the credential that the server holds so that your inference provider accepts its model calls. The inference provider is where the model runs, and it is the Claude API by default. The server, `cma-server`, runs the agent loop and calls the provider whenever the agent needs the model. Applications and workers don't need this credential: applications hold the server API key, and workers that poll the server hold an environment key.